# Support reply: "Do we need to leave Converse to send blueprints to Claude?"

**The question.** An architecture firm calls Claude Opus 4.5 through the Converse API on Amazon Bedrock's `bedrock-runtime` endpoint. It wants to send building plans as PDFs, along with many site photos, and asks whether that means rewriting the integration for the InvokeModel API and how much material one request can hold.

**The reply.**

The PDFs alone are no reason to switch. On `bedrock-runtime`, Claude's PDF support is available through Converse and through InvokeModel, so your existing integration can send the plans.

Two separate ceilings limit how much fits in one request:

1. **Tokens.** The context window for Claude Opus 4.5 on `bedrock-runtime` is 200k tokens. Claude Opus 4.1, Claude Sonnet 4.5 and Claude Haiku 4.5 share that figure. Claude 4.6 and later models have a 1M-token window on the same endpoint.
2. **Bytes.** Bedrock caps the request payload at 20 MB. Large documents and big batches of images might reach that cap while the token count is still below the model's limit, so measure the payload size as well as the tokens. A model with a 1M-token window is still subject to the 20 MB cap.

One later change could call for InvokeModel. Today your standing instructions, such as "refer to rooms by their plan labels", go in the top-level `system` parameter, which is how Converse accepts system instructions. If you want to add system instructions partway through a conversation, for example when a reviewer moves from floor plans to electrical drawings, you need the InvokeModel API. Mid-conversation system messages are offered there on select models only, so confirm that your model is among them first.